# Design note: what an unset `Thinking` field means across Claude versions

A Go service that routes requests to several Claude models through the Anthropic Go SDK cannot treat omitted settings as uniform. Two settings matter here. `Thinking` in `anthropic.MessageNewParams` enables Claude's internal reasoning, which shows up in the response as `ThinkingBlock` content placed ahead of the final `TextBlock`. Effort governs the cost-quality balance.

Omitting `Thinking` gives three different situations:

- **Opus 4.7 and Opus 4.8.** No thinking takes place.
- **Claude Opus 5.** Thinking is on by default. The request runs adaptive thinking, where Claude decides when and how much to reason, just as if the adaptive union had been sent.
- **Claude Opus 5.5, Claude Opus 5.6 and Claude Sonnet 5.6.** Thinking is always on. An unset field and the adaptive union, `anthropic.ThinkingConfigParamUnion{OfAdaptive: &adaptive}` with `adaptive` being an `anthropic.ThinkingConfigAdaptiveParam`, are equivalent.

Omitting effort also varies by model. Claude Opus 5 falls back to `high`. Claude Opus 5.5, Claude Opus 5.6 and Claude Sonnet 5.6 fall back to `medium`.

Two design consequences follow. First, a request written for Opus 4.8 with no `Thinking` field starts running adaptive thinking when its model changes to Claude Opus 5, so response handling should not assume that the first content block is the answer. Second, a move from Claude Opus 5 to Claude Opus 5.6 lowers the default effort from `high` to `medium` with no other code change. A service that wants a particular depth on Claude Opus 5.6 sets `Effort` under `OutputConfig` explicitly.